**`/readyz` and `doctor` for the self-hosted Agent Proxy**

`/readyz` and `doctor` are two checks for Claude Code's self-hosted Agent Proxy (public beta), run on its Linux VM after you enable and start the `agent-proxy` systemd unit. The `/readyz` endpoint should answer 200 within about 30 seconds:

```bash
curl http://127.0.0.1:8081/readyz
```

The `doctor` subcommand should pass. Run it as the proxy's account, and replace `claude` with the full path of that account's `claude`:

```bash
claude self-hosted-agent-proxy doctor --key-file <path>
```